**A resumption token in `thread.params`**

`thread.params` holds the params of a message thread (beta) in the Anthropic TypeScript SDK, and a resumption token you gave the thread can stay there. What to do when trying again depends on whether the thread kept your message, which it did if `thread.messages` grew during the failed call. If the message wasn't kept, pass the token again. Otherwise the token remains in `thread.params`, so remove it before reusing those params with other messages.